**Decision guide: which Zoom Apps sample to read**

The zoom-apps-sdk skill, in the partner-built Zoom plugin for Claude (anthropics/knowledge-work-plugins repository), sets out a three-stage learning path through Zoom's official samples for the Zoom Apps SDK (`@zoom/appssdk`). The statuses below are the skill's own.

**A newcomer** should open `zoomapps-sample-js`. This vanilla JS Hello World is described as the simplest and most up-to-date sample. It is active, was last updated in Dec 2025 and uses SDK ^0.16.26.

**A developer who needs In-Client OAuth, Guest Mode or Collaborate** moves on to `zoomapps-advancedsample-react`, the comprehensive second stage. Built with React and Redis on SDK 0.16.0, it is also active, with a last update in Oct 2025.

**A developer building one particular feature** picks a specialized sample for Layers, Serverless or Camera Mode:

- Custom video layouts use the Layers API, which `runRenderingContext()` starts in immersive or camera mode. The matching sample, `zoomapps-customlayout-js`, is stale (Nov 2023, SDK ^0.16.8).
- A serverless design points to `zoomapps-serverless-vuejs`, which uses Firebase and is stale (Aug 2024, SDK ^0.16.21).
- Camera Mode has `zoomapps-cameramode-vuejs`, for which no status is given.

Collaborate Mode, which shares state across participants, also has a dedicated sample. `zoomapps-texteditor-vuejs` uses Vue and Y.js and is stale (Oct 2023, SDK ^0.16.7).

**For small interface tasks**, the skill's table of common APIs names the method directly: `expandApp({ action })` expands or collapses the app panel, and `showNotification()` displays a notification in Zoom.

**Anyone looking for a community library** will find one listed, `harvard-edtech/zaccl`, the Zoom App Complete Connection Library.